**What does "tagged symbol" mean in the Anthropic Ruby SDK?**

It's the SDK's form of enum value. The library has no dependency on `sorbet-runtime`, so Sorbet `T::Enum` instances aren't something it can provide. Its enum constants are always primitives when the program runs, while Sorbet sees a more specific type:

```ruby
# :auto
puts(Anthropic::MessageCreateParams::ServiceTier::AUTO)

# Revealed type: `T.all(Anthropic::MessageCreateParams::ServiceTier, Symbol)`
T.reveal_type(Anthropic::MessageCreateParams::ServiceTier::AUTO)
```

The `puts` line outputs the value of `:auto`. The `T.reveal_type` line shows the tag: the constant is typed as both a `ServiceTier` and a `Symbol`.